**More tools can't hurt, so why not leave web access on?**

*My Claude Managed Agents agent refactors code and never looks anything up online. I was going to leave the web tools on in case they come in handy. Using the Rust SDK.*

Switch them off. The agent toolset's web fetch and web search tools should be on only when the job needs the web, and yours doesn't. Each tool has a config type of its own, so you disable them separately through `.add_config(...)`:

```rust
let toolset = BetaManagedAgentsAgentToolset20260401Params::new()
    .add_config(BetaManagedAgentsWebFetchToolConfigParams::new().enabled(false))
    .add_config(BetaManagedAgentsWebSearchToolConfigParams::new().enabled(false));
```

These beta types are imported from `anthropic::types::beta::agents`. Attach the toolset with `.add_tool(toolset)` on the agent's `AgentCreateParams`.